**Which tools does the CoinGecko connector expose to Claude? I'd like the exact names.**

The CoinGecko connector's page in the Claude marketplace lists twelve tools:

- `compare-coins`
- `get-categories`
- `get-coin-history`
- `get-coin-info`
- `get-coin-market-chart`
- `get-coin-markets`
- `get-crypto-news`
- `get-global-market`
- `get-top-gainers-losers`
- `get-trending`
- `search-coingecko`
- `send_feedback`

Nine of the twelve names begin with `get-`, and the other three are `compare-coins`, `search-coingecko` and `send_feedback`. The spelling differs in one case: eleven CoinGecko tool names separate their words with hyphens, whereas `send_feedback` is written with an underscore.